Anthropic's announcement of Claude in Chrome on August 25, 2025 described browser-using AI as inevitable. The company reasoned that so much work happens in browsers that Claude would become substantially more useful if it could see what a user is looking at, click buttons and fill forms. It also said that browser-using agents powered by frontier models were already emerging, which in its view made the work on browser safety especially urgent.